**Code review: a message helper upgraded to v2 of the Claude Ruby SDK**

The pull request moves a typed Ruby project to SDK v2, which uses Claude API version `2026-10-21`. One helper was left untouched:

```ruby
def build(hash)
  Anthropic::MessageParam.new(hash)
end
```

**Constructor call.** In v2, `MessageParam.new` takes keywords only. Expand the hash:

```ruby
def build(hash)
  Anthropic::MessageParam.new(**hash)
end
```

The result is an instance of the class for the given role. Callers should know that an `ArgumentError` is raised if `role:` is absent or names something other than the three roles. Where the role is always the user, `Anthropic::UserMessageParam.new(content: "Hello, Claude")` skips `role:` entirely.

**Sorbet signature.** The helper's signature declares `Anthropic::MessageParam` as its return type, and that type no longer accepts an instance. Change it to `Anthropic::MessageParam::Variants`, which names the user, assistant, and system classes. Another signature mentions `MessageParam::OrHash`, which is gone; each role class has its own `OrHash`. Beta helpers need `BetaMessageParam::Variants`.

**RBS file.** A value declared there as `Anthropic::MessageParam` exposes no `role` or `content`. Switch to `Anthropic::Models::message_param`, now the union of the three classes where it used to be the hash form. For beta, the alias is `Anthropic::Models::Beta::beta_message_param`.

**Moved constants.** Search for `MessageParam::Content` and replace it with `Anthropic::MessageContentParam`, or `Anthropic::SystemMessageParam::Content` when the message is a system message. Under `Anthropic::Beta`, `BetaMessageParam::Content` turns into `BetaMessageContentParam` or `BetaSystemMessageParam::Content`, and `BetaMessageParam::ClearAt` turns into `BetaSystemMessageParam::ClearAt`. The `Role` enum modules are still present in v2.